**Stored with the attestation, readable by nobody in the organization**

An organization can hold an attestation comment that none of its members can read. This happens when the comment was saved first and data-handling settings that prevent saving comments took effect later. The comment is kept, yet claude.ai's Security posture page hides it. Downloading the page's report will not reveal the text, and querying the Compliance API will not either.